# Decision guide: update a KB article or write a new one

The `/kb-article` skill, from the customer-support plugin in Anthropic's knowledge-work-plugins repository, gives four conditions for revising an existing knowledge base (KB) article and four for creating a new one.

**Update the existing article if any of these holds:**

- The product changed and the steps need refreshing.
- The article is mostly right but lacks a detail.
- Feedback indicates that a specific section confuses customers.
- Someone found a better workaround or solution.

**Create a new article if any of these holds:**

- A new feature or product area needs documentation.
- A resolved ticket reveals a gap, meaning that no article exists for the topic.
- The existing article covers too many topics and should be split.
- A different audience needs the same information explained differently.

**If the new article answers a common question, test whether it is an FAQ.** The skill's rule is that an answer needing a walkthrough is a how-to, not an FAQ. A true FAQ takes the question in the customer's words as its title, gives a direct answer of 1-3 sentences, and follows with Details and Related Questions. The answer belongs in the first sentence, and related FAQs are grouped and linked to each other.

**Place the article in its lifecycle.** The skill names five stages. A Draft is written and needs review, and a Published article is live and available to customers. Needs update marks an article flagged for revision because of product change, feedback or age. An Archived article is no longer relevant but is preserved for reference, while a Retired one is removed from the knowledge base.